One bucket labeled "unknown" swallows every row in a weekly report for a franchise gym network. The report should show how often each region's Claude Enterprise organization had its security results read, and a single central job does all the reading with one key.

That key is a Compliance Access Key for the parent organization, which can name any linked organization in `GET /v1/compliance/organizations/{organization_id}/security_posture`, the Compliance API's Security posture endpoint. The report groups the resulting `compliance_api_accessed` activities by `organization_uuid`, and that field is `null` when the request used a key for the parent organization.

The activity's `url` field names the organization that was read, so the report should group on the organization found there. One activity is recorded per request that passes the key, scope and version checks without a query parameter, failed requests included, so the totals count attempts.